**Feeding a doc, deck, or dashboard from a sheet in Claude**

Suppose a team keeps its budget in a sheet inside Claude and wants a dashboard or deck to read its numbers from that sheet. That link can't be set up, because docs, decks, and dashboards can't use a sheet as their data source. Charts can still be added within the sheet itself. The restriction belongs to Claude Sheets, Claude's built-in spreadsheet, which is a beta feature of the Pro, Max, Ultra, Team, and Enterprise plans.